**Q: My skill has `SKILL.md` plus several support files. If I upload an update in Claude Desktop for Claude for Government, does it merge with what's there? I figured a zip with just the changed files would be enough.**

A partial zip would cost you files. The outcome depends on what you provide:

- **New instructions only.** Uploading a new `SKILL.md`, or saving the one that Claude rewrites in Chat, leaves the skill's other files as they are.
- **A multi-file package.** A `.skill` or `.zip` file that holds several files replaces the whole skill and deletes any file that it leaves out.

If only the instructions changed, upload `SKILL.md` alone. When you upload a package with several files, include every file that the skill should keep.